# The six working skills of the privacy-legal plugin, compared

Anthropic's claude-for-legal repository on GitHub includes privacy-legal, a plugin for in-house privacy counsel. Its cold-start-interview skill describes six commands as the things the plugin does best. Four abbreviations recur in them: a DPA is a data processing agreement, a PIA is a privacy impact assessment, a DPIA is a data protection impact assessment under GDPR, and a DSAR is a data subject access request.

| Command | Works on | Produces |
|---|---|---|
| `/privacy-legal:dpa-review` | A DPA | A review against the team's playbook that flags deviations from its positions and auto-detects processor versus controller |
| `/privacy-legal:use-case-triage` | A processing activity | One of three calls: PIA, mandatory GDPR DPIA, or proceed, with privacy-policy conflicts surfaced |
| `/privacy-legal:pia-generation` | A structured intake | A PIA in house format, with risk analysis, regulatory classification and a recommendation |
| `/privacy-legal:dsar-response` | A DSAR | A walkthrough that verifies, locates, assesses exemptions and drafts the response letter |
| `/privacy-legal:reg-gap-analysis` | A new regulation | A gap list and a remediation plan with owners and deadlines |
| `/privacy-legal:policy-monitor` | Saved PIAs, DPA reviews and triage results | The places where the privacy policy no longer matches practice, plus proposed edits to match reality |

Two pairs are easy to confuse. Triage and PIA generation differ in that the first decides which assessment an activity calls for, if any, and the second writes a PIA. Gap analysis and policy monitoring both test the team's policy, but against different things: `reg-gap-analysis` diffs it against a new regulation, while `policy-monitor` compares it with how the team actually practices.

The cold-start-interview skill singles out triage as the suggested first run, on one real processing activity, calling it "the fastest way to see whether your playbook is capturing the right cuts." Every output of the plugin is a draft for attorney review, not a legal conclusion.